# Review comments on a rollout plan: GitLab-synced Claude plugin marketplace

The plan under review sets up an organization plugin marketplace on a Claude Enterprise plan, synced from a self-managed GitLab instance (beta).

```
1. Token: fine-grained PAT, Repository: Read only
2. Firewall: allow inbound HTTPS from Anthropic's outbound IPs
3. URL: https://gitlab.example.com/platform/claude-plugins
4. Sync automatically: on, Claude creates the webhook
5. Choose a marketplace name
```

**Line 1 needs more permissions.** A fine-grained personal access token requires Project: Read, Branch: Read, and Repository: Read. Its user must hold at least the Reporter role on the marketplace project and on plugin source projects on the same host. Group and project access tokens also work, and a legacy (scoped) token needs `read_api` at minimum.

**Line 2 covers one direction only.** The instance also has to reach `api.anthropic.com` over outbound HTTPS to deliver automatic-sync webhooks. Please confirm that the hostname resolves to a public IP address, and have the PEM CA certificate ready if a private authority issued the TLS certificate.

**Line 3 is fine.** The HTTPS URL is entered under Organization settings > Plugins & skills > "Marketplaces" > "Add" > "Sync from GitLab," and nested subgroups are accepted. The plan omits Default access, which the same form asks for before "Create."

**Line 4 conflicts with line 1.** Claude creates the webhook only with the Maintainer role on the project plus Webhook: Create and Delete (or the `api` scope on a legacy token). Otherwise someone adds it by hand once. Either way, every push to the default branch then triggers a sync.

**Line 5 can go.** The marketplace is named after the project path, and Claude creates it after reading the default branch and validating the marketplace file.